`id`, `filename` and `size_bytes` are fields on every file object that `client.files.list()` yields in the Anthropic TypeScript SDK (0.119.0 or later, with the Claude Files API out of beta). `id` holds the file ID, `filename` holds the file's name, and `size_bytes` gives its size counted in bytes.

```typescript
for await (const f of client.files.list()) {
  console.log(f.id, f.filename, f.size_bytes);
}
```